# Troubleshooting: the Claude Code terminal looks different after 2.1.353

Four display changes shipped in Claude Code 2.1.353 on December 18, 2026. Each one can be reversed.

**Symptom: animations stopped moving on a Mac.**
Cause: the release made most animations hold still when the Mac's Reduce Motion setting is on.
Fix: open `/config` and turn off "Reduce motion".

**Symptom: the transcript turns dim when `/model` opens.**
Cause: dialogs such as `/model` were changed to dim the transcript behind them in fullscreen. This does not apply on third-party providers.
Fix: set `CLAUDE_CODE_DIM_BEHIND_DIALOGS=0`.

**Symptom: `U+` codes appear on screen and in text you pasted elsewhere.**
Cause: invisible characters were changed to show as `U+` codes, and copied text includes those codes. Third-party providers are excluded from this change too.
Fix: set `CLAUDE_CODE_SHOW_HIDDEN_CHARACTERS=0`.

**Symptom: desktop notifications show part of the conversation.**
Cause: on most claude.ai accounts, desktop notifications were changed to display the session's name and the start of Claude's reply.
Fix: turn off "Show previews in local notifications" in `/config`.

Two of the fixes are `/config` options, and two are variables. To apply both variables in one shell before starting Claude Code:

```bash
export CLAUDE_CODE_DIM_BEHIND_DIALOGS=0
export CLAUDE_CODE_SHOW_HIDDEN_CHARACTERS=0
claude
```